**A conversation about Claude keys between a platform engineer and her mentor**

**Priya:** We build on the Claude API, so ours is a Claude Console organization. I have a Developer API key. Can my script use it to manage the organization?

**Tomas:** That key is for calling Claude, in one workspace or several, workspaces being the divisions of the organization. Managing the organization takes a Console Admin API key.

**Priya:** I'll make one.

**Tomas:** Only admins create them. It also isn't a narrow credential: it manages the whole Console organization.

**Priya:** The sales side uses claude.ai under a Claude Enterprise organization. Is it the same kind of key there?

**Tomas:** That organization has its own kind, the Enterprise Admin API key. It manages a Claude Enterprise organization through whichever APIs its scopes cover.

**Priya:** Suppose I want the Console organization's activity records.

**Tomas:** Those are the Activity Feed, read through the Compliance API, the API that reads records for audits. A Console Admin API key can read them if it was created after the Compliance API was turned on, so compare those two dates before reusing a key.

**Priya:** One more. Our deployed service isn't a person. What should it be?

**Tomas:** A service account, which is how a Console organization represents a program rather than a human. Your code acts as one when it uses Workload Identity Federation, and also when it uses a service account key.